Tired of writing near-identical access entries, a developer at a fitness-app company wonders whether one wildcard could admit every service registered under `spiffe://prod.example.com/ns/inference/` to the Claude API. Those URIs are SPIFFE IDs, the workload identities that SPIRE issues.

A Workload Identity Federation rule can do that. Its `subject_prefix` field treats a SPIFFE ID as opaque text, so two forms work: an exact value such as `spiffe://prod.example.com/ns/inference/sa/worker`, or a prefix with a trailing `*` such as `spiffe://prod.example.com/ns/inference/*`. Patterns more complex than these call for a Common Expression Language (CEL) `condition`.

Whether to use the wildcard depends on who lives under the path. It is right only if every workload registered there should map to the same Anthropic service account. If the workout-plan generator and the meal-log parser need different accounts, each rule should stay as specific as its workload allows.